**Q: Core Maintainers just voted on our MCP SEP. Who updates the status, and does a yes mean we're done?**

A: The sponsor updates it, meaning the Maintainer or Core Maintainer who represents the group backing your Specification Enhancement Proposal (SEP). Once the Core Maintainers have decided, the sponsor records one of two outcomes on the PR and in the SEP header: `accepted` if the proposal was approved, or `rejected` if the Core Maintainers declined it.

A yes does not finish the work. In the Model Context Protocol process, `accepted` means the SEP is approved and still waiting for its specification text, reference implementation and conformance work. It reaches `final` only after those artifacts are complete and the sponsor has verified them.